Group sharing for plugins is an option on Claude Enterprise plans. It lets a user share a plugin with groups as well as with individual people, and it works only once an admin has turned it on. On Claude Team plans, users share plugins with specific colleagues; Anthropic lists sharing with groups for Enterprise.